**Hang on. Raw schemas for Claude structured outputs are supposed to set `additionalProperties` to false, yet the Java builder has me calling `putAdditionalProperty()` over and over. Am I adding exactly what I'm meant to forbid?**

No, the two names only look related. In the Claude Java SDK, `putAdditionalProperty()` on `JsonOutputFormat.Schema.builder()` is the general method for adding any schema keyword, `type`, `properties` and `required` included. Each value gets wrapped in `JsonValue.from(...)`. The JSON Schema keyword `additionalProperties` is one more key that you set through that same method:

```java
JsonOutputFormat.Schema schema = JsonOutputFormat.Schema.builder()
    .putAdditionalProperty("type", JsonValue.from("object"))
    .putAdditionalProperty("properties", JsonValue.from(
        Map.of("title", Map.of("type", "string"))))
    .putAdditionalProperty("required", JsonValue.from(List.of("title")))
    .putAdditionalProperty("additionalProperties", JsonValue.from(false))
    .build();
```

`JsonValue` is imported from `com.anthropic.core`.